**An entire agent in one block of a shell script**

Name, model, a system prompt spanning several lines and a list of tools can all sit together in a script, with no flags and no separate file. The `ant` CLI for the Claude API reads them as YAML from stdin, and a heredoc supplies it to the beta command `ant beta:agents create`:

```sh
ant beta:agents create <<'YAML'
name: Research Agent
model: claude-opus-5-6
system: |
  You are a research assistant.
  Cite sources for every claim.
tools:
  - {type: custom, name: search_docs, description: Search the docs, input_schema: {type: object, properties: {query: {type: string}}}}
YAML
```

To keep the shell from expanding anything in that text, quote the delimiter as `<<'YAML'`.